Sofia's dashboard for her team's agent offers an "apply" button that collects every tool server it knows by name and submits the lot in one go. One entry always comes back with an error, although nothing about it was edited. It is one of the built-in servers that the Claude Code CLI started at startup.

In the TypeScript Agent SDK, a `setMcpServers()` call that names such a built-in MCP (Model Context Protocol) server doesn't get that entry applied. Claude Code drops it and reports it in `errors`, the `Record<string, string>` field of the `McpSetServersResult` that the call resolves to. The fix for Sofia is to filter the CLI's built-in startup servers out of the set she submits, and to give any server of her own a name that none of them uses.